**Our Windows fleet has mixed Claude Science versions and custom data directories. Does `claude-science uninstall --purge` hit the same folder everywhere?**

It doesn't, so check versions first. In the now-closed Claude Science desktop app on Windows, the default data folder is `%USERPROFILE%\.claude-science\`, and the data directory holding members' work may be set elsewhere.

* **Version 0.1.73 and later** delete the default data folder and all of its contents. A data directory located outside that folder is kept. One exception: `--quiet` without `--yes` keeps the default data folder when the data directory is outside it.
* **Version 0.1.72 and earlier** delete the data directory wherever it sits, with no confirmation prompt. The default data folder survives if the data directory is outside it.

These deletions are permanent.